**Q: I bundle the Anthropic TypeScript SDK and use only a small part of it. Has anything been done to let bundlers strip out the rest?**

Yes, version 0.126.0 (2026-09-15) included two performance improvements for this. The first added the following setting so that bundlers can drop unused modules:

```
"sideEffects": false
```

The second marked the SDK's classes as pure so that bundlers can drop unused classes. One change works at the module level and the other at the class level. Both are part of the SDK itself from 0.126.0, so a project on an earlier version gets them by upgrading.